ZDR, short for zero data retention, can be offered to end customers on Claude Platform on AWS and on Claude Models on Google Cloud (Anthropic managed). On either platform you accept the **Platform Zero Data Retention terms**, and you do it in the Verification Portal. The instructions for opening the portal are given per platform. If you offer ZDR, plan how to separate traffic with your Anthropic account team before linking anything.